Two engineers at an online tutoring company disagree. Both want live audio and transcripts from Zoom lessons, but one wants to install a ready-made library and the other wants to write the connection handling by hand.

The Zoom plugin for Claude, in Anthropic's knowledge-work-plugins repository, lays out both options on its use-case page for Zoom RTMS (Realtime Media Streams), the WebSocket service for live meeting media. The first approach is the SDK, `@zoom/rtms`, which the page calls best for most use cases and documents in an SDK Quickstart. The second is a manual WebSocket implementation, listed as best for full protocol control and documented under Manual WebSocket.

The deciding question for the pair is whether they need full control over the protocol. If they do, the manual route is the one meant for that. Otherwise `@zoom/rtms` is the option described as suiting most cases.